Effort levels on Claude Platform guide behavior and do not impose a strict token budget. Choosing a lower level of the effort parameter does not stop a Claude model that supports it from thinking: faced with a sufficiently difficult problem, the model still thinks, only less than it would at a higher level. For models where adaptive thinking is available, such as Claude Opus 5.6 and Claude Fable 5.2, effort is the recommended way to control how deep the thinking goes.